The developer of a gym's booking assistant has been gluing the member's class preferences onto the front of every message by hand before sending it. The Claude Agent SDK offers a dedicated place for this: a hook, which is a function the SDK calls on lifecycle events, can inject text into the model's context through its return value.

For the `UserPromptSubmit` event, which fires when a user message is about to go to the model, a Python hook returns:

```python
return {
    "hookSpecificOutput": {
        "hookEventName": "UserPromptSubmit",
        "additionalContext": "This member prefers morning yoga classes",
    }
}
```

The outer key is `hookSpecificOutput`. Inside it, `hookEventName` names the event and `additionalContext` carries the text that gets injected into the model's context. With this hook in place, the developer can remove the string concatenation from the sending code.